**Q: Can I point `agents` at a folder in my Claude Code plugin manifest, the way I do with `skills`?**

No, the two have opposite rules. Entries under `agents` must be `.md` files, while entries under `skills` must be directories.

Both belong to the path-only fields of `plugin.json`, along with `outputStyles`, `workflows`, and `experimental.themes`. Each of these five takes a single path or an array of paths, and those last three accept either a directory or a file.

```json
{
  "agents": ["./custom-agents/reviewer.md", "./custom-agents/tester.md"],
  "skills": ["./extra-skills/", "."],
  "outputStyles": "./styles/"
}
```

Here each agent file is listed individually, `skills` names two directories (`"."` is the plugin root), and `outputStyles` uses one path. All paths are relative to the plugin root.